**`get_final_message()` hands me a message, not my Pydantic object. Where is the object? (`anthropic` Python SDK, streaming with `output_format`.)**

It sits on that message, as `message.parsed_output`. When you open `client.messages.stream()` with `output_format=Order`, where `Order` is your model class, the final message exposes the parsed result under that attribute.

Look at `message.stop_reason`, the field that says why generation ended, before you touch it. Treat any value other than `"end_turn"` as having no structured output and raise an error that includes the reason:

```python
with client.messages.stream(..., output_format=Order) as stream:
    message = stream.get_final_message()
if message.stop_reason != "end_turn":
    raise RuntimeError(f"No structured output: {message.stop_reason}")
order = message.parsed_output
```

Only the last line reads the object, and it runs only after the guard has passed.